**Q: After someone approves my Zoom OAuth app, I figured the access token would be right there in the callback URL. Isn't it?**

No, the callback carries a code that still has to be exchanged. The Zoom plugin's Authentication Guide (Anthropic's `knowledge-work-plugins` repository) shows Zoom's User OAuth redirect arriving with `code` and `state` query parameters:

```
https://yourapp.com/callback?code=AUTH_CODE&state=STATE
```

Your app then POSTs that code to `https://zoom.us/oauth/token` to get the access token:

```bash
curl -X POST "https://zoom.us/oauth/token" \
  -H "Authorization: Basic $(echo -n '{clientId}:{clientSecret}' | base64)" \
  -H "Content-Type: application/x-www-form-urlencoded" \
  -d "grant_type=authorization_code&code={authCode}&redirect_uri={redirectUri}"
```

Authentication is Basic, using the base64 encoding of `clientId:clientSecret`. The form-encoded body holds `grant_type=authorization_code`, the code and the redirect URI.